An hourly job at a wind-farm maintenance firm re-downloads every completed block of its Access Transparency log and diffs it against the previous copy, because the author was unsure how long a block stays valid. The diffs have always been empty.

That is by design. In the transparency log (beta), read through the Compliance API, a full hash tile (a filled block of 32-byte SHA-256 hashes) is immutable. So is a full entry bundle, the matching block of leaf entries, since caching is identical for both. Full ones arrive with this header:

```
Cache-Control: private, max-age=604800, immutable
```

The `max-age` of 604800 seconds is seven days. An HTTP client cache that honors the header can reuse these responses and spare the hourly downloads.

The rule covers full tiles only. Partial tiles, addressed with `.p/{width}`, are superseded as the tree grows and are served with `Cache-Control: private, no-store`.